**Grouping per-chunk spans with a streamed request**

Spans opened while iterating over a Claude Python SDK stream land beside the `anthropic.messages.create` span in the trace, not beneath it. During the loop body, OpenTelemetry does not treat the SDK's span as current, so new spans cannot nest under it. To keep chunk handling and the request together, put the call and the loop inside one span of your own with `start_as_current_span`. Here `tracer` is your OpenTelemetry tracer, and the SDK's tracing is a beta feature.

```python
with tracer.start_as_current_span("stream_haiku"):
    with client.messages.stream(
        model="claude-sonnet-5-5",
        max_tokens=2000,
        messages=[{"role": "user", "content": "Write a haiku about distributed tracing."}],
    ) as stream:
        for text in stream.text_stream:
            with tracer.start_as_current_span("handle_chunk"):
                print(text, end="", flush=True)
```